On a freshly issued laptop, analyst Yuki finds a plugin active in Claude Code even though she has installed nothing locally. She switches it off, yet it keeps working.

Its id ends in `@synced`. That suffix means she or her organization turned the plugin on for her claude.ai account, and Claude Code downloaded it. A synced plugin is on unless its manifest sets `defaultEnabled: false`, in the cases where that setting applies, or a settings file sets `"<name>@synced": false`.

One exception explains Yuki's symptom. When an organization marks a plugin as required, disabling it yourself has no effect. For a synced plugin that isn't required, such as one named `report-kit`, this entry would turn it off:

```json
{
  "enabledPlugins": {
    "report-kit@synced": false
  }
}
```